Dispatchers at a towing company lean on their job-assignment assistant all day, so its developer wants the current container to keep serving until one with the new credential has proven itself.

A Docker Compose install of a Claude Enterprise MCP tunnel handles this by briefly running two tunnel clients. With the new connect token already stored in `data/connect-token`, run this from the deployment directory:

```bash
OLD=$(docker compose ps -aq tunnel-client)
docker compose up -d --no-deps --no-recreate --scale tunnel-client=2 tunnel-client
NEW=$(docker compose ps -aq tunnel-client | grep -v "$OLD")
```

`OLD` captures the existing container before scaling. The `tunnel-client` service then grows to two, and the second client reads the new token. `NEW` captures that second container.

Two conditions apply. The tunnel must be below its tunnel client limit, since an extra client joins for a short time. All steps of the switch must also run in one shell, where `OLD` and `NEW` are set.